Custom video layouts and virtual camera overlays are two effects that a web app running in Zoom's embedded browser can render. The first is called immersive mode and the second is called camera mode. According to the `zoom-apps-sdk` skill in the partner-built Zoom plugin of Anthropic's knowledge-work-plugins repository, both are provided by one feature of the Zoom Apps SDK (`@zoom/appssdk`): the Layers API.